**Revoking a member's access to the unified Claude experience**

When an Enterprise admin needs to take Claude's combined chat and Cowork experience away from someone, removing that person's role does it, and so does switching the setting off. Claude verifies access with each request, so the member is cut off from the experience once either change is made. The setting being checked appears in admin settings as Chat and Cowork unified.